Before choosing what to change in a litigation practice profile, a user needs to see what is currently set. Ten groups are therefore listed, each with its present value summarized in one line. The list opens with company / who you are, practice role and side, continues through risk calibration, landscape, house style and the severity vocabulary map, and ends with people, workflow and integrations. Showing this grouped map is the second step of the customize skill in the litigation-legal plugin, part of Anthropic's claude-for-legal GitHub repository.